Every Monday, Rosa, the events coordinator at a catering company, copies client emails out of Outlook, downloads menus from SharePoint, and pastes everything into a Claude chat to get a summary of the week. She then pastes Claude's draft replies back into her mail by hand.

The Microsoft 365 connector for Claude replaces that routine. Once her work account is connected, Rosa can ask Claude about her Outlook, SharePoint, OneDrive, and Teams content directly. The connector also has write tools, the tools that change content. When they are on, Claude can send mail or update files for her.

Setup comes first. On Team and Enterprise plans, an Owner adds the connector in Claude. On every plan, a Microsoft Entra Global Administrator approves it for the company's tenant, meaning its organization in Microsoft Entra.